Writing a first configuration for the proxy of a Claude Enterprise MCP tunnel stack comes down to one map and one caution. The caution is that `mcp-proxy` doesn't start when its configuration holds a key that it doesn't recognize. The map pairs a name with each destination, written as `scheme://host:port` with the path left off. That map is the `routes` field, the only required one, and nothing is filled in for it by default.